The owner of an online pet supply shop is comfortable letting Claude read her ClickFunnels data, but she hesitates over letting it change anything. Her question is how an edit to a record actually reaches her account, and under whose authority it is made.

Every write action made through the ClickFunnels connector for Claude is performed through the ClickFunnels V2 API, with the user's permissions. A write action is one that changes data, such as creating or updating a record. When the shop owner asks Claude to update a contact, that change goes through the ClickFunnels V2 API under her own permissions. She also grants read/write permissions per category at the time she connects.